The Windmill HR connector for Claude offers a feature called workforce insights. It can query aggregated stats, and it can surface each person's top collaborators through organizational network analysis. Among the tools listed for the connector in the Claude marketplace is this one:

```
ona_collaborators_top_query
```